**Is a vault the right place for my agent's Claude API key?**

*I always assumed vaults were the safe home for any secret. So if my Claude Managed Agents agent needs a Claude API key, I put it in a vault and I'm covered, right?*

No. A vault is where Claude Managed Agents (beta) keeps credentials for an agent, but credentials for the Claude API itself are an exception. Do not hand the agent a Claude API key, and do not hand it an access token for the Claude API either. Storing one in a vault still counts as giving it to the agent.

The rule holds in any environment. Switching the networking mode from `unrestricted` to `limited`, or choosing a different environment type, does not make it acceptable to supply these credentials.